**Q: What is cubic, and who's behind it?**

cubic is an AI-powered code review platform that uses Claude to help engineering teams ship high-quality code faster. It was founded by former Instagram and Meta engineers. The two founders are Allis Yao and Paul Sanglé-Ferrière, and Yao previously led engineering teams at Instagram and Meta. Anthropic's customer case study on the company, titled "cubic ships code 60x faster with Claude", describes how the founders noticed code review becoming the new bottleneck as AI tools changed software development: developers could generate features at unprecedented speed, and reviewing that code couldn't keep pace.